When a reply in a library's research assistant takes too long, the developer cannot tell which side is responsible. Part of the work happens in his own service, where a catalog lookup runs, and part happens at the Claude API. He wants both halves on one timeline.

Claude Platform has two kinds of OpenTelemetry tracing: SDK tracing and API tracing. Either can be set up alone, or they can run together. With both in place, a request's SDK spans and API spans (a span is one step, such as a model request or a tool use) appear in a single trace, and everything that either kind captures is included. That combination gives him the timeline. He can ask Claude Code to handle the setup with this prompt:

```text
Set up OpenTelemetry tracing with the Claude API and Anthropic SDK
```